**Q: If a user types "/weather San Francisco" in Zoom Team Chat, I assume my bot gets just "San Francisco" as the command text, without the "/weather" part. Right?**

A: Right. The Team Chat webhook guide in the Zoom plugin, a partner-built Claude plugin in anthropics/knowledge-work-plugins, uses exactly this case as its illustrative flow. The user types "/weather San Francisco" in Zoom Team Chat, and Zoom sends a POST request to your Bot Endpoint URL, the address configured for the bot. Your server receives the webhook with `payload.cmd = "San Francisco"`, so `cmd` holds the text that follows the slash command. In the example, the server then calls a weather API and sends a chatbot message back to the user with the weather data.